Anthropic's text watermark is a mark carried by text that supported Claude models generate. It identifies that text as AI-generated content. The watermark applies to supported models and platforms, and Anthropic lists the coverage in its support article "How Claude marks AI-generated content." A developer who calls a supported Claude model through the Claude API doesn't need to add anything to a request for the watermark.